**The moment I make a channel private, Claude Tag's stricter memory rules kick in. Correct?**

There is a delay. When a public channel becomes private, or when a guest joins a channel, the limits on Claude Tag memory don't take effect immediately. They apply once Claude receives the change from Slack and finishes processing it. Until then, Claude can keep following the earlier rules.

The gap matters because the rules differ by channel type. In a public channel, Claude can save to that channel's notes or to the workspace notes, which it reads in every channel in the workspace. In a private channel, it saves to that channel's notes only and treats the workspace notes as read-only. A newly private channel can stay under the public rules until processing finishes.